**Three services, two images. Is that a copy-paste slip in the Claude Enterprise MCP tunnel `docker-compose.yaml`?**

It's intended. `setup` (the setup component) and `mcp-proxy` (the stack's proxy) both run from `PROXY_IMAGE`, the `tunnel-gateway` image. What sets `setup` apart is that it overrides the entrypoint with `/setup` and is placed under a Compose profile named `setup`. The third service, `tunnel-client`, has an image of its own in `TUNNEL_CLIENT_IMAGE`. These are the relevant lines:

```yaml
services:
  setup:
    image: ${PROXY_IMAGE:?}
    entrypoint: ["/setup"]
    profiles: ["setup"]
  mcp-proxy:
    image: ${PROXY_IMAGE:?}
  tunnel-client:
    image: ${TUNNEL_CLIENT_IMAGE:?}
```

Your `.env` file therefore needs just those two image variables, each pinned by digest.